**Worked example: one question, two Claude API calls, one Wolfram Alpha lookup**

This trace follows the sample run printed in the Claude Cookbook's Wolfram Alpha LLM API recipe of April 3, 2024, a Python example whose code sets `MODEL_NAME = "claude-haiku-5-5"`. The user asked, "What are the 5 largest countries in the world by population?"

*First call.* The application sent the question through `client.messages.create` along with a definition of the `wolfram_alpha` tool. The response's stop reason, the field that says why Claude stopped generating, was `tool_use`. Claude was requesting the tool, and it passed the user's question unchanged as `search_query`.

*Tool execution.* The application queried Wolfram Alpha and received a long text result. That text went back to Claude in a `tool_result` block inside a user message.

*Second call.* This time the stop reason was `end_turn`, and the content held a single text block:

```
According to Wolfram Alpha, the 5 largest countries in the world by population are:

1. India - 1.43 billion people
2. China - 1.43 billion people 
3. United States - 340 million people
4. Indonesia - 278 million people
5. Pakistan - 241 million people
```

A short paragraph followed the list, beginning "Together these 5 countries account for about 3.71 billion people."

The reply shows two things about that run. Claude named the tool as the origin of its answer in the first four words, and every population figure matched what Wolfram Alpha had returned. Claude also selected from the raw result: it kept the five populations and their combined total, and it dropped unrelated material such as GDP and employment statistics.